User-defined client tools suit custom business logic, internal APIs and proprietary data on the Claude API. Choosing them puts two duties on the application. It handles execution, running the operation named in each `tool_use` block and answering with a `tool_result` block. It also drives the agentic loop, which repeats the exchange for as long as this condition holds:

```
stop_reason == "tool_use"
```

Claude sees only the schema and the returned results, never the implementation.